The `overloaded_error` type on a 503 from the Compliance API local session endpoints, which cover sessions that run on users' machines, stands for four separate conditions. The local-sessions index may be unavailable, captured content may be unavailable, retention overrides may not be evaluable yet, or session tags may be unreadable. Each condition has its own message body, but `error.type` is identical across them. A client therefore reads `error.message` to decide how to react, which is an exception to the usual Compliance API practice of matching on the status code and type.